**Q: I've always kept agent prompts short, basically "be helpful," and trusted the model to work out the rest. Why would that go wrong for a support agent?**

The customer-support breakout in Anthropic's agent-sdk-workshop demonstrates this pitfall. When the support prompt only says to be helpful and lists no investigation steps, the model in that exercise interprets it as "give the customer what they asked for." On ticket T-1050 the customer asks for a refund of a "duplicate" $149 charge, and the lazily prompted agent typically grants it, even though the account is past due and both charges are legitimate. The breakout's careful prompt adds what the short one lacks: look up the customer, search the knowledge base, and add a note explaining the reasoning.